Control over merging remains with a human when Claude agents review a pull request in this design: the agents do not merge anything, and they do not push commits to the branch of the pull request's author. What they produce is a single comment that rates the risk of the change and offers a fix for every proven bug, and a person then chooses what goes in. These limits describe the pull request review crew, found in `pr-review-crew/` of Anthropic's claude-quickstarts repository on GitHub.